# Review: a shortcut link for the Claude mobile app

A teammate submitted this link for a phone shortcut meant to open the Claude Code new-session composer in the Claude app for iOS and Android:

```
claude://code/new?prompt=Fix the failing test&branch=main&folder=src&mode=review
```

**`prompt` is fine.** The parameter for prefilled composer text is `q`, and `prompt` is an accepted alias, so the name can stay. Either spelling carries the same text.

**The value is not encoded.** Every parameter value in a `claude://` link must be URL-encoded. The spaces need to become `%20`.

**`branch` has nothing to attach to.** The `branch` parameter requires `repo`, and the link has none. Add the repository in `owner/name` form and encode its slash as `%2F`.

**`folder` does nothing here.** Both `folder` and `file` are desktop-only parameters that the mobile apps ignore. Remove it.

**`review` is not a valid mode.** The `mode` parameter pre-selects the session mode and accepts only `plan` or `code`. Even a valid value is ignored when that mode isn't available on the user's plan, so the shortcut shouldn't depend on it taking effect.

Revised link:

```
claude://code/new?prompt=Fix%20the%20failing%20test&repo=anthropics%2Fclaude-code&branch=main&mode=plan
```

Two conditions apply before this is shared with the team. Anyone running the shortcut needs Claude Code access on their account, since the link won't work otherwise, and `repo` is applied only if `anthropics/claude-code` is in that person's connected GitHub account.